A pest-control advice app sends questions to Claude Fable 5.2 with Claude Opus 4.8 as backup. Its logs label every answer with the model named in the request, and the code assumes that a backup guarantees an answer. Both habits are wrong under refusal fallbacks, the beta Claude Messages API feature (`fallbacks` parameter, header `anthropic-beta: server-side-fallback-2026-07-01`) that re-runs a declined request on another model. The response's `model` field names the model that produced the message, so the logs should record that. The fallback model can also refuse, and `stop_reason: "refusal"` on the final response means the whole chain declined. With the raw HTTP response body in `$response`:

```bash
# Which model produced the message
echo "$response" | jq -r '.model'

# "refusal" here means every model in the chain refused
echo "$response" | jq -r '.stop_reason'
```